A graduate student, Leo, wants to feed the spoken audio of his lab's Zoom seminars into a machine-learning model while the seminars are running. He has installed the Zoom plugin for Claude and opened its `setup-zoom-websockets` skill, since that one deals with persistent, low-latency connections.

That skill sends him elsewhere. It states: "For real-time audio/video/transcript data, use the **rtms** skill instead." The reason is the kind of data involved. Zoom WebSockets carry event notifications, for example `meeting.started` or `recording.completed`, which tell an app that something happened. Audio, video and transcripts come through RTMS (Realtime Media Streams), which the skill associates with AI/ML and live transcription.

Leo should therefore work from the plugin's `rtms` skill for the seminar audio. The `setup-zoom-websockets` skill remains the right reference if he also wants his app to react to meeting or user events.